A grant-writing helper built in Python needs a moment of control right after a long drafting session is summarized, and then it needs Claude to carry on. Threshold compaction, the Claude Messages API beta that summarizes older context into a `compaction` block, does this in two calls: one that pauses and one that resumes.

```python
import anthropic

client = anthropic.Anthropic()
messages = [{"role": "user", "content": "Help me draft a grant proposal"}]

response = client.beta.messages.create(
    betas=["compact-2026-01-12"],
    model="claude-opus-5-6",
    max_tokens=16000,
    messages=messages,
    context_management={
        "edits": [{"type": "compact_20260112", "pause_after_compaction": True}]
    },
)

if response.stop_reason == "compaction":
    messages.append({"role": "assistant", "content": response.content})
    response = client.beta.messages.create(
        betas=["compact-2026-01-12"],
        model="claude-opus-5-6",
        max_tokens=16000,
        messages=messages,
        context_management={"edits": [{"type": "compact_20260112"}]},
    )
```

Two cautions apply. The block's `content` can be `None`, meaning no summary exists, and then the original messages must be retained. The `if` line also overlooks a summary blocked by safeguards, where the stop reason is `refusal`; checking for the `compaction` block catches every pause.